Artists at an animation studio complained that attaching files to Claude had become sluggish, and so had responses in which Claude used tools. The developer was puzzled, because the new review service was only in shadow mode.

Shadow mode does not remove these waits in Inference hooks, a Claude Enterprise-only feature that gets allow or deny verdicts from an organization's AI security server. With file checks on, every checked upload is held until its verdict arrives, in shadow mode too. With **Validate tool calls** on, the same is true of a response that produces a tool call frame. Under enforcement, the server's round trip is added to each governed request across the organization. The remedy is a fast verdict path, load-tested before rollout to a large organization. A server that stores frames can respond first and persist afterwards, which keeps storage off the user's critical path.